**The "Custom" member role in Claude Enterprise**

"Custom" is a value for a member's role in a Claude Enterprise organization, alongside the built-in User, Admin and Owner roles. A member set to "Custom" does not automatically inherit the capabilities that are enabled for the organization, which is how this role differs from User. Each capability the member needs has to be explicitly granted by a custom role, and that custom role has to be assigned to one of the groups the member belongs to.